**`claude daemon stop --any`**

Run `claude daemon stop --any` after deploying a corporate launcher setting such as `processWrapper` in Claude Code.

```bash
claude daemon stop --any
```

The supervisor, the per-user process that hosts background agents, keeps the launch configuration it started with for as long as it runs. Once you've run the command, the next `claude agents` or `--bg` starts a supervisor that honors the launcher setting.